**Q: We've loaded plenty of instrument exports into our LIMS. Before importing a flattened ASM table, I'd expect to have to confirm how the system wants units handled, since they could be separate columns or part of the value. Does Anthropic's instrument-data-to-allotrope skill say so too?**

It does. The skill's flattening guide, in the bio-research plugin of the anthropics/knowledge-work-plugins repository, covers converting hierarchical ASM JSON to flat tables and gives four pieces of advice for importing the result into a LIMS (laboratory information management system):

- Match the column names to the field names in the LIMS schema.
- Use ISO 8601 date format for timestamps.
- Ensure that sample IDs match existing LIMS sample identifiers.
- Check whether the LIMS expects units in separate columns or embedded in values.

The units check is the one you describe, and the other three cover column names, timestamps and sample identifiers.